**Building one tab per Security posture category**

*Our internal page shows Compliance API Security posture controls in tabs by category. What categories exist, and may I put anything unrecognized under "Other"?*

The category is each control's `section` field, and it has 10 values: `identity_access`, `data_privacy`, `capabilities`, `connectors_integrations`, `chats_desktop_mdm`, `cowork_admin_console`, `cowork_desktop_mdm`, `claude_code_admin_console`, `claude_code_managed_settings` and `healthy_adoption`.

That list can grow. An unknown value should be treated as a section of its own, so give it a separate tab instead of an "Other" bucket. Deriving the tabs from the data does this for you. In Python, with `posture` as the parsed response:

```python
from collections import defaultdict

tabs = defaultdict(list)
for control in posture["controls"]:
    tabs[control["section"]].append(control)
```